**Q: Does the type of lesson, reading versus writing, change what gaps the `k12-lesson-differentiation` skill assumes?**

It does. When there is no formative data, the English language arts reference of Anthropic's `k12-lesson-differentiation` skill tells Claude to assume that the below-level student has gaps in the "most proximal prerequisite" for the lesson's primary literacy skill, meaning the prerequisite nearest to it. For a comprehension-focused lesson, the assumed gaps are vocabulary and fluency. For a writing-focused lesson, they are organizational and sentence-level structure. This assumption sits alongside the skill's default profiles by grade band, which also apply only when no diagnostic data is available.